## `generate_tool_call_response()` as the second half of a turn

For a turn that continues (`stop_reason` of `tool_use` or `pause_turn`), `generate_tool_call_response()` on the Claude API's Python beta tool runner executes the tools and provides the matching `tool_result` user turn. An application that mirrors the history appends this value after the assistant turn, provided it is not `None`. A paused turn has no such response.

```python
tool_turn = runner.generate_tool_call_response()
if tool_turn is not None:
    history.append(tool_turn)
```

The API rejects a history in which a continued turn lacks its tool-result half.